**Q: I was told the Marketing plugin's `/seo-audit` can't do keyword research without Ahrefs or Semrush hooked up. True?**

That is mistaken. If tools are not connected, the `/seo-audit` skill in the Marketing plugin (anthropics/knowledge-work-plugins) tells Claude to research the keyword landscape with web search instead. It also tells Claude to include this note:

> "For more precise volume and difficulty data, connect an SEO tool like Ahrefs or Semrush via MCP. The audit will auto-populate with ranking data."

Keyword research therefore runs either way. Connecting such a tool via MCP adds more precise search volume and difficulty figures and fills the audit with ranking data automatically.